**Q: I assumed better image accuracy always costs more output tokens. Is that the trade with Claude Fable 5? Also, some of my uploads are flipped or noisy.**

That trade doesn't generally apply here. Compared with Claude Opus 4.8, Claude Fable 5 interprets dense technical images, web applications, and detailed screenshots with substantially higher accuracy, and it often does so while using fewer output tokens. "Often" isn't "always", so measure token use on your own images.

For the difficult uploads, Claude Fable 5 is trained to use bash and crop tools to handle images that are flipped, blurry, or noisy. Those are the tools to offer it when your inputs are in poor shape.